A startup's chief technology officer plans to trial automated approval rules in a watch-only setting and assumes that, since nothing is being enforced, the trial will cost nothing.

That assumption may be wrong for Claude Approvals, the beta agent in Anthropic's Claude Ship that applies an approval policy written as a file in the repository. Claude Approvals has no base charge, but the contents of the policy can generate costs in two ways.

Classifiers, the team's own natural-language signals in a policy, are billed on the tokens they use. A policy that uses Claude's review also triggers a billed Code Review, and it does so even in observe mode. To anticipate the cost of her trial, she should check whether the policy file includes classifiers and whether it relies on Claude's review.